A citation that fails under review, a protocol with a flaw in it, or a finding placed wrongly in a regulatory submission: these are the kinds of AI mistakes that carry real consequences in life sciences, according to Anthropic. Data in the field is also split across discovery, development and manufacturing, by the same account. Anthropic makes both points on its Life sciences AI adoption index page on claude.com.